**Q: Tool call failed. How do I flag that to Claude?**

Add `"is_error": True` to that call's `tool_result` block. The Python `run_task()` agent loop in the Claude Cookbook's latency optimization guide decides this from the result text: any result that starts with `"ERROR: "` gets the flag, and successful results omit the field. In this code, `uses` holds the reply's `tool_use` blocks and `results` holds the matching result strings:

```python
blocks = [
    {"type": "tool_result", "tool_use_id": b.id, "content": r}
    | ({"is_error": True} if r.startswith("ERROR: ") else {})
    for b, r in zip(uses, results, strict=True)
]
history.append({"role": "user", "content": blocks})
```

The error text still goes in `content`, and failed results travel in the same user message as the successful ones.